Before the first round of a Claude cost search begins, the developer writes down what any prompt edit, effort cut or model swap must show on the eval. It must keep quality near the current configuration, be cheaper by a set amount, and work for the predicted reason. These pre-registered tests are the three adoption gates, named quality band, cost margin and mechanism. Passing two of them is not enough, because adoption requires every gate.